# Tool search behavior by Claude Code version

Tool search in the Claude Agent SDK defers tool definitions until the agent needs them, and the `ENABLE_TOOL_SEARCH` environment variable controls it. Three Claude Code versions mark changes in when it is on.

**v2.1.221: Google Cloud's Agent Platform.** Before this version, the SDK disabled tool search for all Agent Platform models unless you set `ENABLE_TOOL_SEARCH`. The SDK now decides by model generation. Claude Opus 4.5, Sonnet 4.5, Haiku 4.5, and later have it on by default. For earlier models, whose serving stacks reject the beta header that tool search requires, definitions load upfront and the variable can't change that.

**v2.1.227: `CLAUDE_CODE_DISABLE_EXPERIMENTAL_BETAS`.** While this variable is set, tool search stays off, and a developer who sets `ENABLE_TOOL_SEARCH` can't turn it back on. From v2.1.227 onward, an organization can keep tool search on under the variable through managed settings. Whether that override applies depends on how you sign in and connect.

**v2.1.304: LLM gateways.** An agent reaches a gateway through `ANTHROPIC_BASE_URL`. Before v2.1.304, the SDK disabled tool search behind such a gateway unless `ENABLE_TOOL_SEARCH` was `true`, `auto`, or `auto:N`. Tool search is now on by default there, with nothing to set. A gateway may still reject it.

For an upgrade, this means that an agent with the variable unset changes behavior in two places. Tool search turns on at v2.1.221 for supported Agent Platform models, and at v2.1.304 for agents behind a gateway.